Each morning a Python job turns a team's standup notes into a digest. It takes the result from the Claude API with `response.content[0].text`. One day the responses begin to include thinking, and the job fails on that line.

Position is no longer a safe way to find the answer. A response that includes thinking starts with a `thinking` block, so `content[0]` has no `text` field. The answer sits in the blocks whose `type` is `text`, and the job should select by that field:

```python
digest = "".join(
    block.text for block in response.content if block.type == "text"
)
```

Switching to `content[1]` would be a fragile patch, since some responses have no thinking block at all. Filtering by `type` works in both cases.